**`"done"` versus `"done\n"` in a tool handler**

A handler that tests a string argument for equality with `"done"` won't match `"done\n"`. Such a mismatch can surface after a move from Claude Sonnet 4, since Claude Sonnet 5.6 keeps trailing newlines in string values, so exact comparisons need review. Escaping is a second difference in tool input, and it affects code coming from Claude Haiku 4.5 and Claude Sonnet 4.5 as well as Claude Sonnet 4. Reading the arguments with a standard JSON parser is the fix for that one.